# Design note: safeguards when Claude Desktop sessions act on each other

Claude, working in one session of the Claude Desktop Code tab, can message or archive your other desktop sessions. Claude Code makes the origin of each message visible and applies three safety behaviors.

**Visible origin and orderly delivery.** A message appears in the receiving session as a card labeled with the sending session's title and a link back to it. A receiver that is mid-task isn't interrupted: Claude Code holds the message, and Claude reads it when the current work finishes. The receiving Claude can reply. Archived sessions can't receive messages, and Claude tells you when a message doesn't go through.

**Approval before archiving.** You get an approval card before Claude archives a session. Auto mode and Bypass permissions mode are the exceptions, because in those permission modes Claude can archive without a card. Switch to Manual if you want to be asked.

**The receiver controls what comes in.** Every message is checked against the receiving session's inbound controls, and the check runs even when that session lacks cross-session messaging, the separate feature for messaging your other Claude Code sessions. With `crossSessionInbound` set to `refuse` in the receiving session, Claude Code drops these messages and reports the refusal to the Claude desktop app. Before v2.1.234, Claude Code dropped every such message to a receiving session without cross-session messaging.

**The receiver's permissions still apply.** Claude Code quotes each incoming message and attributes it to the session that sent it. When Claude acts on one, it follows the receiving session's own permission settings.